A legal operations analyst comparing contract tools asks what confidentiality term length or survival period Anthropic's legal plugin treats as acceptable out of the box.

There is no such figure. The nda-review skill in the `commercial-legal` plugin of the claude-for-legal repository does not ship with default positions on non-disclosure agreement terms. Its stated reason is that "the law, the market, and each team's risk tolerance vary too much for hardcoded defaults to be safe."

Positions come from the team instead. They are kept in the `NDA triage positions` section under the matching side of `## Playbook` in `~/.claude/plugins/config/claude-for-legal/commercial-legal/CLAUDE.md`, which Claude is told to read before triaging. When that section is missing or silent on a term, the skill has Claude ask the user for the team's position.